A customer support platform routes hard questions to Claude Opus 5.6 and hands simpler follow-ups in the same conversation to another model. The developer considers stripping the Opus reasoning from the stored history at each handoff, on the assumption that the other model has no use for it.

The assumption is right, but the stripping is a mistake. Thinking blocks from Claude Opus 5.5 carry over to several other models. Blocks from Claude Opus 5.6 don't carry over, and the API drops them from requests to other models, so the application has no cleanup to do.

The platform should keep sending the full history with those blocks intact. If a later question routes the conversation back to Claude Opus 5.6, the model can read its earlier thinking blocks only if they are still in the history that the application sends.